**One Microsoft 365 login path for every computer**

A help-desk lead supports staff who connect Claude Desktop to Microsoft 365. Some people get a Company Portal dialog and others get a Windows account dialog, so her team maintains two sets of instructions. She would like everyone to sign in through a web browser.

Her company has a third-party (3P) deployment, and the key she needs is `microsoftAuthBroker`, which Claude Desktop v1.19367.0 (2026-07-07) added for 3P deployments. The dialogs come from the native account brokers, Company Portal and the Windows account broker, which handle the sign-in. Setting `microsoftAuthBroker` to `disabled` forces browser-based Microsoft 365 sign-in instead of either one. She asks the deployment's administrator to set that value, and her team can then document the browser sign-in alone.